**Q: First push of a new branch from our Claude Code self-hosted runner uploads the whole tree when the clone is old. Any fix?**

Claude Code 2.1.257 addressed this case by improving the runner's git configuration option:

```bash
claude self-hosted-runner --configure-git
```

From that release, the option also enables git push negotiation. The effect is that the first push of a new branch from a stale clone uploads only the new commits instead of the whole tree. Your situation, an out-of-date clone pushing a branch for the first time, is the one that the change describes.